Samuel's newsletter tool recovers from broken streams by sending the saved text to the Claude Messages API and asking Claude to continue. It then marks the draft "done". An editor finds a done draft that still ends mid-paragraph.

The second stream can fail to finish as well, for example by reaching the `max_tokens` length limit or by ending early. Its `stop_reason`, which tells why Claude stopped, needs the same check as the first. In the Python SDK, with `...` standing for the resume request's `model`, `max_tokens`, and `messages`:

```python
with client.messages.stream(...) as stream:
    rest = ""  # the resumed text
    for text in stream.text_stream:
        rest += text
    end = stream.get_final_message().stop_reason
    if end != "end_turn":
        raise RuntimeError(f"incomplete: {end}")
```

Only `"end_turn"` means Claude finished. On this error, the tool can offer to send the request again, and it should clear the text after a `"refusal"`. Resuming works for text only, on Claude 4.6 and later models.